**Where did the agent's time go?**

Imagine that one variant of a Claude agent takes longer per run than another. With only a total for each run, nobody can say whether the model responded slowly or a tool it called did. Answering the question takes finer records: tokens, cost and timing captured for each model call and each tool call individually. This practice is the per-call breakdown expected of agentic evals.